**What does `canceling` mean on a Claude Message Batch?**

It is the state a batch enters once cancellation has been initiated through `POST /v1/messages/batches/{message_batch_id}/cancel` in the Claude Message Batches API. A batch in `canceling` has been told to stop, but the cancellation is not final yet. During that window the system may complete any requests that are both in progress and non-interruptible, and it finalizes the cancellation after that.

In practice, your code should not treat the cancel call as proof that all work halted at that instant. To see how many requests were actually canceled, read the `canceled` count in the batch's `request_counts`.